**Writing into a merged range**

Putting text or a formula into merged cells with openpyxl means targeting a single cell, the anchor at the top left of the range. Anthropic's xlsx skill tells Claude to write there and nowhere else in the merge. The remaining cells cannot accept a value, because openpyxl represents each of them as a `MergedCell`, an object whose `.value` attribute is read-only.